**Two minutes to find your test request**

You have 2 minutes after a member's test tool call to look for it in a Claude Enterprise MCP tunnel's proxy log. From a Docker Compose deployment directory, run:

```bash
docker compose logs --since 2m mcp-proxy | grep "request completed"
```

Helm installs pass `--since=2m` to `kubectl logs` instead. The connector's hostname identifies your line, and it sits in the `request_host` field. Multi-host or multi-cluster setups keep calling the tool and checking every log until each has a fresh entry, except when the procedure specifies one install. Research preview tunnels are eligible starting at release 3.0.0.